**Review checklist for an `anthropic_beta_bedrock_agent` configuration**

This resource of the Anthropic Terraform provider describes a Managed Agents agent on Amazon Bedrock. The checks below cover the limits and uniqueness rules of its nested blocks.

**IAM role**
- `execution_identity` contains the required `aws_role` attribute.
- The ARN in `role_arn`, such as "arn:aws:iam::123456789012:role/my-agent-runner", is no longer than 2048 characters.

**MCP servers**
- Every `mcp_servers` entry has the required `aws_agentcore_gateway` attribute.
- Each server's `gateway_arn` names a different gateway from the agent's other servers.
- Each `name` is unique and has 1-255 characters. `mcp_toolset` configurations refer to the server by this name.

**Agents that a coordinator may spawn (`multiagent.coordinator.agents`)**
- All entries point to distinct agents after `self` and string forms are resolved.
- `self`, which allows recursive self-invocation, appears at most once.
- No two listed agents share a name, whatever the letter case.
- Each referenced agent exists, is not archived, and has no `multiagent` setting of its own, since the depth limit is 1.

**Skill folders mounted from S3 (`skills.s3_mount`)**
- `s3_uri` follows `s3://bucket/folder/`, with at least one folder name.
- The URI fits in 1024 characters with any `{session_id}` template variable filled in.
- The bucket is a general purpose bucket, given by name and not by an access point alias.
- `mount_path`, the mount location in the sandbox, sits under `/mnt/` and uses only letters, digits, `.`, `_`, `-` and `/`.
- The path has no empty, "." or ".." segment and no trailing `/`.
- The path has at most 1024 characters, and each segment at most 255.
- The path is not `/mnt/workspace`, `/mnt/memory`, or anything under either one.